**Q: In the document that `/process-doc` produces, what's supposed to go under Purpose, Scope and Process Flow? They sound like they overlap.**

Each has a separate job in the standard operating procedure (SOP) template used by the `/process-doc` skill in Anthropic's Operations plugin. Purpose explains why the process exists and what it accomplishes. Scope sets the boundaries by stating what is included and what is excluded. Process Flow shows how the work proceeds, either as an ASCII flowchart or as a step-by-step description. These are the template's placeholders (the RACI Matrix section, which lies between Scope and Process Flow, is left out here):

```markdown
### Purpose
[Why this process exists and what it accomplishes]

### Scope
[What's included and excluded]

### Process Flow
[ASCII flowchart or step-by-step description]
```